GetSession (`GET /v1/sessions/{session_id}`) returns the details of a single session in the Claude Managed Agents beta. Two list operations sit beside it, and both are paginated, meaning results come back in pages.

```
GET /v1/sessions                        ListSessions (paginated)
GET /v1/sessions/{session_id}           GetSession
GET /v1/sessions/{session_id}/events    ListEvents (paginated)
```

ListSessions lists the sessions themselves. ListEvents lists the events of one session and is the endpoint used for polling. The beta header for all three is `anthropic-beta: managed-agents-2026-04-01`.